`morning-plant-pulse`, in the Claude for Manufacturing plugin, stores one day record for each production day. The record is keyed `<site>_<YYYY-MM-DD>` and kept in the `pulse_days` collection that belongs to the site's dashboard. The skill is idempotent, meaning that a re-run overwrites that day's record on the same dashboard. Week-over-week movers are taken from these stored day records and never from a prior page.